**Compliance API and Access Transparency as CMEK requirements**

The Compliance API and Access Transparency both figure in the requirements for adding a customer-managed encryption key (CMEK) through the Admin API on Claude Platform. The Compliance API has to be on. For Access Transparency, Anthropic has to have approved the organization. A third organization-level condition sits beside these two: CMEK itself must be turned on for the organization. All three need to hold before the key is added.